`ant --debug beta:agents list` does two jobs in a single run of `ant`, the Claude API's command-line tool. The `beta:agents list` part asks for the list of agents, a resource that is in beta. The `--debug` part additionally writes the HTTP request and response underlying that call, headers and body included, to stderr. The API key does not appear in that trace, because the CLI redacts it.

```bash
ant --debug beta:agents list
```